Cost Optimization on Claude Platform includes a topic that its title does not suggest: time. Besides its material on spending, the page explains how to tell a Claude model that time matters and how to show the model the elapsed time. A developer looking for either technique can open `https://platform.claude.com/docs/en/about-claude/models/optimizing-for-cost-and-intelligence.md` and find the guidance there.